Code review shows Hana, a team lead, that every Zoom call in her service handles failure differently, and some never record which value Zoom rejected. She wants one shared way to read responses.

The `handleApiResponse(response)` pattern in the common-errors reference of the partner-built Zoom plugin for Claude fits this need. When `response.ok` is false, it parses the JSON error body and logs the HTTP status. If `error.errors` is an array, as in Zoom validation errors, it logs each `field` and `message`. It then throws an Error made of the Zoom code and message. A successful response is returned as parsed JSON.

```javascript
async function handleApiResponse(response) {
  if (!response.ok) {
    const error = await response.json();
    
    console.error(`API Error ${response.status}:`, error);
    
    // Check for validation errors
    if (error.errors && Array.isArray(error.errors)) {
      error.errors.forEach(err => {
        console.error(`- Field "${err.field}": ${err.message}`);
      });
    }
    
    throw new Error(`${error.code}: ${error.message}`);
  }
  
  return await response.json();
}
```